**A tunnel token got pasted into chat. Can I replace it through an API?**

*Hoping I don't have to rebuild the whole MCP tunnel.*

Token rotation is one of the operations in the Tunnels REST API, which lives at `/v1/tunnels` on Claude Platform. The API covers:

- creating, listing and archiving tunnels
- registering CA certificates
- revealing or rotating the tunnel token

Calls need an access token with the `workspace:manage_tunnels` scope, obtained through Workload Identity Federation, since Admin API keys aren't accepted. Send the beta header `anthropic-beta: mcp-tunnels-2026-06-22` and `anthropic-version: 2026-10-21` too. The Tunnels API reference has the individual endpoints and schemas. MCP tunnels are in research preview, and tunnels in Claude Enterprise use their own credentials.